**`addVaultId` on a Claude Managed Agents session (Java SDK, beta)**

`SessionCreateParams.builder().addVaultId(...)` attaches a vault to a Claude Managed Agents session in the Anthropic Java SDK. A vault is a store of credentials for MCP servers. The agent object lists each MCP server by name and URL only, so the vaults on the session supply the credentials for those URLs.

```java
var session = client.beta().sessions().create(SessionCreateParams.builder()
    .agent(agent.id())
    .environmentId(environment.id())
    .asyncTools(BetaManagedAgentsSessionAsyncToolsEnabledParams.builder().build())
    .addVaultId(vault.id())
    .build());
```

The agent, the environment and the vault must already exist, because the call refers to all three by ID.